A geometry-homework helper has a model draw triangles and circles as vector markup. To check the drawings, a developer splices each `<svg>` block directly into the body of his custom eval page.

That placement is not allowed on a hand-written page in Claude's eval and hillclimb workflow, meaning a page built in addition to the generated `report.html`. Model output counts as data, never as markup for the page, and an `<img>` element is the only permitted way to show SVG that a model wrote. Such pages also load nothing from the network and carry a `Content-Security-Policy` meta tag with `img-src data:`, so the drawing is inlined as a `data:` URI:

```js
const b64 = Buffer.from(modelSvg).toString("base64");
const img = `<img src="${esc("data:image/svg+xml;base64," + b64)}">`;
```

Here `esc` is the generator script's single escape function, which applies to attributes as well as text.